**A startup notice about the model you requested**

When an interactive Claude Code session opens with a notice about its model's retirement or replacement, the installed version has one of two things on record. Either the model ID you asked for has a retirement date on your provider, or Claude Code remaps that model to a newer one. That notice is the warning for retiring models, and startup is where interactive sessions display it.